When a customer asks which file to run to create their Amazon S3 bucket setup for Enterprise Frontier Safeguards (EFS), the platform has exactly one to hand over. It is the file whose accompanying commands already contain the customer's user profile ID and the platform's organization ID. The platform finds it in the Claude Console, at the Create in AWS step of the **Connect storage** dialog box.